**Existing shapes for new sibling code in anthropic-sdk-ruby**

The anthropic-sdk-ruby CLAUDE.md asks new sibling code to follow the shape already in place, and it names four paths:

- `Runner#read_field` handles reads from something that may be a hash or a model.
- `Helpers::Messages.distill_input_schema_models!` and `tool_api_name` handle tool serialization and API names.
- `parse_input_schemas!`, the `unwrap` step, handles structured-output parsing, and any new response path has to thread through it.
- The lazy `require` in the Vertex client is the pattern for optional gems.